**How to Convert a Vi-CELL BLU Export with the instrument-data-to-allotrope Skill**

The instrument-data-to-allotrope skill in Anthropic's bio-research plugin (repository anthropics/knowledge-work-plugins) converts instrument files to Allotrope Simple Model (ASM) format. It presents itself as an example skill, one that shows how skills can automate schema transformations, parse instrument outputs and generate production-ready code. These steps follow its quick start and its four-step workflow.

**Before starting, install the requirements.**

```bash
pip install allotropy pandas openpyxl pdfplumber --break-system-packages
```

**1. Establish the instrument type.** It is auto-detected from the file contents or specified by the user.

**2. Parse the file.** The native route is the allotropy library; a flexible fallback parser is the alternative. The native call takes a file name and a `Vendor` value:

```python
from allotropy.parser_factory import Vendor
from allotropy.to_allotrope import allotrope_from_file

asm = allotrope_from_file("instrument_data.csv", Vendor.BECKMAN_VI_CELL_BLU)
```

**3. Generate the outputs.** These are ASM JSON, a flattened CSV and Python parser code for a data engineer. In the CSV, every measurement occupies its own row and the metadata repeats from row to row, which suits quick analysis, Excel users and systems that lack JSON support. Both CSV and JSON can be produced together.

The skill tells Claude always to validate ASM output before handing it over:

```bash
python scripts/validate_asm.py output.json
python scripts/validate_asm.py output.json --reference known_good.json
python scripts/validate_asm.py output.json --strict
```

The second form compares the output with a reference file, and the third treats warnings as errors.

**4. Deliver the files** with a summary and usage instructions.

According to the skill, the same pattern can be adapted to any data transformation workflow that converts between formats or validates against organizational standards.